A warehouse inventory tool built by Tomasz calls a Model Context Protocol (MCP) server to run slow stock counts. When a clerk abandons a count, his client generates a fresh identifier and puts it in the abort message, and the message points at nothing the server is working on.

The fix lies in how MCP specification 2026-07-28 defines the `notifications/cancelled` notification. Its `requestId` parameter names the request to be cancelled, and that value MUST match the ID of a request the client issued earlier. A newly generated value matches no such request. Tomasz needs to store the `id` of each JSON-RPC request as he sends it and reuse it when aborting. If the stock count went out with the ID `"123"`, the params are:

```json
{
  "requestId": "123"
}
```

Because of communication latency, the notification MAY still arrive after the request has finished.